**I have a script that compares the agent JSON I send to Claude Managed Agents with the JSON that comes back, and it always reports a difference under `model`. Is the API corrupting my config?**

No, two expected behaviors explain the difference. First, the response to an agent create or update echoes `effort` in object form. If you send this:

```json
{"id": "claude-opus-5-6", "effort": "high"}
```

the returned `model` object shows the effort as `{"type": "high"}`. Second, the response fills in any `model` fields that you omitted with their defaults, so it can contain fields that your request never had.

Adjust the comparison accordingly. Convert an effort string to the object form before comparing, and check only the `model` fields that you set yourself.